With the ids of Claude's generated files collected from code execution results, a Go program still has to fetch the contents. Each fetch yields an `*http.Response`: create a local file with `os.Create`, move the data with `io.Copy(out, file.Body)`, and call `file.Body.Close()` afterward. The Anthropic Go SDK call that produces this response is `client.Files.Download(ctx, id, anthropic.FileDownloadParams{})`.

```go
for _, id := range fileIDs {
    file, err := client.Files.Download(ctx, id, anthropic.FileDownloadParams{})
    if err != nil {
        log.Fatal(err)
    }
    out, err := os.Create(id)
    if err != nil {
        log.Fatal(err)
    }
    if _, err := io.Copy(out, file.Body); err != nil { // file is an *http.Response
        log.Fatal(err)
    }
    file.Body.Close()
    if err := out.Close(); err != nil {
        log.Fatal(err)
    }
}
```